**Which computer use steps can safely be grouped**

Entering several form fields, running a chain of keyboard shortcuts, or scrolling to click a known target share one property: no step relies on seeing the result of another. Exploring an interface or recovering from an error lacks that property, as does any workflow in which a failed first action calls for a new plan. Anthropic uses this distinction, in guidance dated May 13, 2026, to recommend grouping for the first kind of work and to avoid it for the second. The grouping is done with the batch tools `computer_batch` and `browser_batch`.